# Design note: version differences in Claude Code's `"defer"` handling

Our integration drives Claude Code through `claude -p` and uses a `PreToolUse` hook that returns `"defer"` to pause at a tool call until our UI has an answer. Behavior changed at two versions, so the integration has to know which one it runs against.

| Situation | Earlier behavior | Current behavior |
| :- | :- | :- |
| The hook defers several calls from one response | Before v2.1.349, one deferred call was kept and the others weren't run | At most one stays pending: the first deferred, named in `deferred_tool_use`. The rest are refused and Claude is told to make them again |
| Claude Code retries the response without streaming | Before v2.1.349, deferred calls went through the normal permission flow | All deferred calls are refused, Claude is told to repeat each, and none stays pending |
| A prompt arrives on resume while the deferred tool is unavailable | Before v2.1.319, the prompt was answered without the tool's result and the call was dropped | The call stays pending until it is run or explicitly dropped |

**Consequences for the hook.** From v2.1.349, a refused call comes back and the hook runs on it again, so the hook must tolerate seeing the same request more than once.

**Consequences for recovery.** On versions before v2.1.319, we send a new prompt once the tool is available, because the original call is gone. On later versions, dropping is deliberate: we resume with a prompt and `CLAUDE_CODE_DROP_UNAVAILABLE_DEFERRED_TOOL` set to `1`.

**Consequences for parsing.** A drop produces the `tool_deferred_unavailable` result with an empty `result` field, followed by a second result containing Claude's answer. Exit code 0 follows unless the answer is an error. With the variable set and no prompt, the call is dropped and the exit code is 1.